**`/advisor` on Claude Platform on AWS**

The `/advisor` command became available in Claude Code sessions on Claude Platform on AWS with version 2.1.300, released October 14, 2026. It is one of three ways to pick an advisor, alongside the `advisorModel` setting and the `--advisor` flag. The release did not start an advisor automatically: none runs until you have picked one. To turn the feature off, set the environment variable `CLAUDE_CODE_DISABLE_ADVISOR_TOOL` to `1`.

```bash
export CLAUDE_CODE_DISABLE_ADVISOR_TOOL=1
```